The address mcp-hr.lusha.com is the host reached by the connector in a talent sourcing plugin from the Claude marketplace on claude.com. A connector is the part of a plugin that links to an external service, and it is listed separately from the plugin's skills. Both the connector that points to mcp-hr.lusha.com and the plugin that contains it are named Lusha Talent Sourcing.